**Closed calls and the cases that end a script**

Closed calls follow from ended scripts in Claude Managed Agents (beta) with async tools: when the server ends a script, it closes that script's open calls, including those that wait on you. Cases that end a script include:

- an interrupt from you
- the agent ending the script
- a script that the server can't resume
- the thread's open scripts passing their memory limit
- a rule at the cap, once the session is at its budget
- an error that ends the scripts
- a stop other than the budget that fails a workflow run's thread

The list isn't exhaustive.